**I'm writing error handling for Claude project tag updates. Where's the specific reason, beyond the status code?**

Read `error.details.error_code` in the response body. For Update Project Tags in the Claude Admin API (beta, for eligible Claude Enterprise organizations), the codes with HTTP status 400 are `cmek_key_disabled`, `invalid_tag_value`, `tag_key_archived`, `tag_value_archived`, `tag_value_not_on_list`, `too_many_unlisted_tag_values` and `unknown_tag_key`. One code, `sandbox_egress_restricted`, arrives with HTTP status 403.

Since seven codes share status 400, branch on the error code instead of the status alone. Keep a fallback path too, because the endpoint can also return the API's general HTTP errors.